The IT coordinator at a veterinary clinic wants appointment reminders drafted automatically and has just opened a Claude API account. She expected a starter balance to experiment with and found none.

That is normal: a new Claude API account includes no free credits. There are three ways forward, and the right one depends on her circumstances.

1. Buy credits on the Billing page of the Claude Console, `platform.claude.com/spending/billing`. The minimum purchase is $5 USD.
2. With a Claude Max, Ultra, or Team plan, claim the monthly API credits that the plan includes.
3. When evaluating the Claude API for enterprise use, contact Anthropic sales at claude.com/contact-sales about a trial.

The clinic has none of those plans and isn't running an enterprise evaluation, so she buys credits.